Nothing showed up in the nightly sync at a municipal water utility, even though an admin had attached a Claude Tag Bundle to the field-crew Slack channel that afternoon. The sync rereads a channel only when its `updated_at` timestamp is newer than the last run.

In the Claude Tag API, a beta for Claude Enterprise organizations only, two kinds of change can leave a channel's `updated_at` where it was:

- **Bundle attachment:** attaching or detaching a Claude Tag Bundle doesn't move the timestamp by itself. To track attachments, check where the Bundle is attached.
- **Reply mode:** the timestamp might not move when a person changes the reply mode setting of a channel shared across workspaces of a Slack Enterprise Grid.

The sync needs a separate pass over Bundle attachments. For channels shared across Grid workspaces, it should reread them regardless of the timestamp.